Creating and managing tasks, searching projects, updating assignments and tracking progress can all be done from a terminal session in Claude Code when the work is held in Asana, the work management platform for tasks, projects and goals. The connection runs through Asana's V2 MCP server. What provides it is the Asana plugin, whose files sit under `external_plugins/asana` in the GitHub repository anthropics/claude-plugins-official.